`/etc/claude-desktop/managed-settings.json`, the Linux file holding the keys that connect Claude Desktop to Claude for Government, has file type and permission requirements. It must be a regular file, so a symlink is not acceptable. Root must own both the file and its directory, `/etc/claude-desktop`. Neither the file nor the directory may be group-writable or world-writable.